`@olaservo/mcp-sdk@1.25.2-sep834.4` is the npm package for the TypeScript SDK reference implementation of SEP-2106, a Model Context Protocol (MCP) proposal created on 2026-01-06 that has since reached Final status. Its code is on the branch `olaservo/typescript-sdk@sep-834-v1x`. The build demonstrates the proposal's loosened type restrictions on a tool's `inputSchema` (the schema for its arguments), its `outputSchema` (the schema for its structured result) and `structuredContent` (the structured result itself). SEP-2106 is preserved as a historical record of the accepted design, so the current MCP specification and its changelog remain the authority on requirements.